**Replacing a homemade cost watchdog**

*We run a cron job that fetches each Claude Managed Agents session, compares `list_cost` with our limit, and stops the session if it's over. Is there a supported alternative?*

Yes: set a session budget and retire the cron job. A budget is a hard dollar cap enforced at public list rates, and it is the recommended way to limit spend instead of polling usage and stopping sessions yourself. The platform prices the session's consumption continuously. Once list cost reaches the cap, it pauses each thread before that thread's next model request. When you carry your limit over, note that a budget's amount is in cents, so "500" means $5. Managed Agents is in beta and needs the `managed-agents-2026-04-01` header.